Before a DMCA takedown is sent, the person with signing authority has to approve it, and three other points need confirming. The user must be the copyright owner or an exclusive licensee with takedown authority. Licenses, grants and earlier consents must have been checked, showing the accused use to be unauthorized. Fair use must have been considered as *Lenz v. Universal* requires, with the conclusion recorded. These four confirmations are requested by the loud gate in send mode of the takedown skill, in the ip-legal plugin of Anthropic's claude-for-legal repository.